When an error in an application built on the Zoom Windows Meeting SDK will not go away, reading the SDK logs is the first fallback that the Zoom plugin's troubleshooting checklist recommends. That checklist belongs to the partner-built Zoom plugin in anthropics/knowledge-work-plugins on GitHub, and it names this location for the logs:

```
%APPDATA%\Zoom\logs\
```